**Finding a coding partner for Python or another language**

Developers who want a collaborator while writing code can get that help whichever major programming language they use, with the strongest results in Python. The collaborator is Anthropic's Claude, which can fill the role of a "pair programmer," a second participant working through code with the developer, and be extremely helpful in it.